**Where is `BetaBatchCreateParams` in the Claude Java SDK?**

*I'm moving a Message Batch to `client.beta().messages().batches()` and assumed every class gets a `Beta` prefix. My IDE isn't finding the params class.*

That assumption doesn't hold for params. The classes that describe a beta batch call keep the same names as their non-beta counterparts: `BatchCreateParams` and `BatchResultsParams`, with no prefix. What sets them apart is the package, `com.anthropic.models.beta.messages.batches`.

```java
import com.anthropic.models.beta.messages.batches.BatchCreateParams;
import com.anthropic.models.beta.messages.batches.BatchResultsParams;
```

The mix-up is understandable, since the result classes on the beta path do carry the prefix, as in `BetaMessageBatch`. For the params classes in Java, search by the plain name and choose the one whose package contains `beta`.